Tomás maintains an internal document bot whose prompt already uses XML tags. He has installed two packaged sets of task instructions and needs a concrete layout for telling the model about them.

In an agent that supports Agent Skills, this list is the skill catalog. In XML it is an `<available_skills>` block with one `<skill>` element per skill, each holding the `name`, the `description` and the `location` of its `SKILL.md` file:

```xml
<available_skills>
  <skill>
    <name>pdf-processing</name>
    <description>Extract PDF text, fill forms, merge files. Use when handling PDFs.</description>
    <location>/home/user/.agents/skills/pdf-processing/SKILL.md</location>
  </skill>
  <skill>
    <name>data-analysis</name>
    <description>Analyze datasets, generate charts, and create summary reports.</description>
    <location>/home/user/project/.agents/skills/data-analysis/SKILL.md</location>
  </skill>
</available_skills>
```

A third skill would get a third `<skill>` element. XML fits Tomás's prompt, but JSON or a bulleted list would serve equally well.